Couples tend to contact a wedding photographer in the evening, when she is shooting a reception or asleep. She worries that a message left overnight becomes a booking for someone else.

Claude for small business, Anthropic's workflow offering for owners, includes a lead-response workflow for this. Claude can work all hours, so an inquiry that arrives at 9pm gets a reply offering two real meeting times, which land in her CRM (the tool where she tracks customers and prospects) before she wakes up. She links the CRM in one click, installs the Small Business plugin, and sets the workflow to run when a new lead comes in. How closely she supervises is her decision, because the owner chooses how often Claude asks for approval.